A startup that once supported its users through a Discord community needs more once it pursues enterprise contracts. It needs logging, monitoring and incident response tooling, plus an observability layer so that its service-level agreements can be enforced. Its codebase must also be audited and hardened to meet the reliability and security standards those contracts set. Anthropic's Founder's Playbook advises founders at the Scale stage to direct Claude Code to do both kinds of work.